Paying $0.50 instead of $1 per million input tokens, and $2.50 instead of $5 per million output tokens, is possible on Claude Haiku 4.5 by sending requests through the Batch API, which takes 50% off both. One batch-related beta should not be assumed to come along with the discount. Up to 300k output tokens on the Message Batches API requires the `output-300k-2026-03-24` beta header, and the models listed for it do not include Claude Haiku 4.5.